A sticky note holds the database password for a fitness app's workout-planning agent, and the API key is pasted in a terminal tab. The developer wants one tidy place for both while she installs on Kubernetes.

The install of self-hosted Claude Managed Agents uses a temporary `secrets.env` file for this, with a generated password:

```bash
cat > secrets.env <<EOF
PG_PASSWORD=$(openssl rand -hex 32)
UPSTREAM_KEY=sk-ant-...
EOF
chmod 600 secrets.env
```

She opens the file in an editor and swaps `sk-ant-...` for her Claude API key. Next she connects to PostgreSQL (16 or later) as an administrator, with `psql` for example, and runs this SQL with the `PG_PASSWORD` value in place of `...`:

```sql
CREATE ROLE cma_server LOGIN PASSWORD '...';
GRANT cma_server TO CURRENT_USER;
CREATE DATABASE cma_server OWNER cma_server;
```

After the Kubernetes Secrets are created, she deletes `secrets.env`. The `cma-server-db` Secret keeps the password.